**A mistyped `TUNNEL_DOMAIN` on one added MCP tunnel host**

Imagine a Claude Enterprise MCP tunnel on Docker Compose where setup issued the server certificate, and the only mistake is `TUNNEL_DOMAIN` on a host that was added from the first one. The stored domain stays, and setup isn't rerun. Fix the added host's `.env`; a wrong `TUNNEL_ID` would also require storing a connect token on it. To apply the change, copy the first host's certificate to that one host and to no other.